A DevOps administrator, Renée, is helping a colleague whose Claude Code guard script prints a correct decision that never applies. She suspects that his shell startup file prints something first, but she would like proof before commenting out lines one at a time.

The script is a hook, a user-defined shell command that Claude Code runs at a specific point in its lifecycle, and the debug log can confirm her theory. She starts Claude Code with debugging on:

```bash
claude --debug
```

Next she triggers the hook and searches the debug log for this text:

```text
Hook output does not start with {
```

A match points to extra output ahead of the JSON. Unless the hook is async, Claude Code reads such output as plain text and ignores the decision. The log is the place to look because a hook that exits 0 leaves no error in the transcript in this case.